**Q: Context is filling up fast in my Claude API tool loop with `claude-sonnet-5-6`. Could my tool results be to blame?**

They could be. Bloated tool responses waste context, and they also make it harder for `claude-sonnet-5-6` to extract what matters. Design each response to carry only high-signal information: keep the fields the model needs to reason about its next step and drop the rest before sending the `tool_result` block.

Look at the identifiers while you're trimming. Stable, semantic identifiers such as slugs or UUIDs are the ones to return, in place of opaque internal references. A tool that finds a help article, for example, might send back the article's slug and title when those are all the next step requires.